**Q: What kinds of reports can `/performance-report` in Anthropic's Marketing plugin do?**

Five. The performance-report skill, found in the knowledge-work-plugins repository on GitHub, has Claude work out which of these the user needs:

- **Campaign report**, covering how one specific campaign performed.
- **Channel report**, covering a specific channel such as email, social, paid or SEO.
- **Content performance**, covering how content pieces are doing.
- **Overall marketing report**, a cross-channel summary on a weekly, monthly or quarterly basis.
- **Custom**, where the user defines the scope.

Report type is the first input the skill lists, and it determines which metrics the report covers for the first four types.